**Q: Method and URL for pulling a Claude-generated file via the Compliance API?**

Use GET against `https://api.anthropic.com`, with the path `/v1/compliance/apps/chats/generated-files/{claude_gen_file_id}/content`. Replace `{claude_gen_file_id}` with the id of the file you want. For a file whose id is `claude_gen_file_abc123`, the full request line is:

```
GET https://api.anthropic.com/v1/compliance/apps/chats/generated-files/claude_gen_file_abc123/content
```

Note the hyphen in `generated-files` and the trailing `/content` segment. The response carries the binary content of a file that the assistant produced through tool use during a Claude chat. Valid ids come from the chat messages endpoint of the Compliance API, `GET /v1/compliance/apps/chats/{claude_chat_id}/messages`.